**Q: I found SEP-2468 about the issuer parameter in MCP auth. Can I implement straight from it, or is it still a draft?**

It is no longer a draft, but it shouldn't be your final reference either. SEP-2468, titled "Recommend Issuer (iss) Parameter in MCP Auth Responses", is a Standards Track proposal for the Model Context Protocol (MCP). It was created on 2026-03-25 and has reached Final status. A Final SEP is kept as a historical record of the design as it was accepted, so any protocol changes made after finalization do not appear in it. Read it to understand the design and its reasoning, then take the authoritative requirements from the current MCP specification and its changelog.